**Two of my speed-up ideas are incompatible. How do I test them in the combination stage?**

Give them separate, alternative combinations. In a measured latency search on a Claude API workload, a combination is a set of changes switched on together and run on your eval, and changes that can't run together never share one. Message threads, a lever that stops you re-sending the conversation, are one case: a thread excludes certain other changes. So the thread goes in one combination and a change it excludes goes in another. Both run on each model, effort and thinking configuration you carried forward, and their results go in the same table.